**Q: We're an in-house team. Am I right that we can ignore matter workspaces when using the hiring-review skill from Anthropic's claude-for-legal repo?**

By default, yes. In the employment-legal plugin, matter workspaces are disabled by default for in-house users (`Enabled` is `✗` under `## Matter workspaces` in the practice-level CLAUDE.md), and the skill then uses practice-level context.

If they are enabled and no matter is active, the skill tells Claude to ask which matter the work is for. You either say `practice-level` or run:

```
/employment-legal:matter-workspace switch <slug>
```

Claude then loads the active matter's `matter.md` for matter-specific context and overrides, and writes outputs to `~/.claude/plugins/config/claude-for-legal/employment-legal/matters/<matter-slug>/`. It is told never to read another matter's files unless `Cross-matter context` is `on`.